**`GH_TOKEN` behind a self-hosted Agent Proxy**

`GH_TOKEN` is the token that a runner's wrapper script normally mints per session so that an installed GitHub CLI (`gh`) can reach GitHub from a Claude Code self-hosted environment. One setup is an exception. Behind a self-hosted Agent Proxy, having `GH_TOKEN` in the session doesn't give `gh` access to github.com. Self-hosted environments are in public beta on Team and Enterprise plans.